**Q: One flat round on the test split and my teammate wants to call our Claude app's eval loop stalled. Too early?**

A: Yes. In an eval hill-climb (the `/claude-api hillclimb` workflow, which improves a Claude-powered app against a fixed eval by analyzing failures, changing something and rerunning), the stall signal is two or three consecutive rounds in which changes that should have helped leave the test score inside the noise band. A single round doesn't meet that bar. Once the pattern does appear, take it seriously: the easy content gaps have been filled, and the remaining failures increasingly come from the grader, the harness, the structure of the artifact you're tuning, or plain variance. Another content edit can't move those, so stop editing content and spend a round categorizing the failures.